**My manager wants a root cause for last night's 529s from the Claude API. What can I honestly write?**

Two explanations fit. A 529 has the type `overloaded_error` and means the API was temporarily overloaded, which can occur when traffic is high across all users. If the failed requests included a JSON output schema for structured outputs, the 529 can instead mean that the API couldn't compile the schema at that moment. The remedy for that case is to retry later.

Your organization hitting its own rate limit would have appeared as a 429 `rate_limit_error`. For the mitigation line in your report: the SDK retries statuses of 500 and above, up to two times by default, unless an `x-should-retry` header says otherwise.